"No value" can be encoded in more than one way: as JSON null, as a key that is absent, or as a language's zero value. The Anthropic SDK accumulator fixtures accept all three when tests check that the expected message is a deep subset of the message accumulated from a stream. Writing `null` in the expected message is what triggers this wildcard match.